Importing External Storage into Terraform does not trigger activation. Only storage that Terraform creates itself gets activated, and that happens within the create. Activation here means the step at which Anthropic checks the bucket in the organization's cloud account. This split between imported and created storage belongs to the Anthropic Terraform provider's `anthropic_beta_external_storage` resource.